Vendored code, meaning third-party code copied into a repository, is off limits in an `anthropic` Python SDK 0.x to 1.x upgrade, and so are installed packages. Neither is ever edited. The inventory search that lists the places to change follows a matching rule: it uses `rg -n -F` for literal strings and excludes virtualenvs, `.git`, build output and vendored code.

```bash
rg -n -F "with_raw_response" src/
```

This example searches a directory holding the project's own code.